A lab equipment maker wants an agent to tidy sensor logs supplied with each run. Nothing in the job involves searching or fetching pages online, so the developer wants the standard tools on and those two abilities off.

The Claude Managed Agents toolset `agent_toolset_20260401` handles this in two layers. `default_config` sets the toolset's defaults, and `configs` holds settings for individual tools by name. In the Python SDK:

```python
agent = client.beta.agents.create(
    name="Log Cleaner",
    model="claude-opus-5-6",
    tools=[
        {
            "type": "agent_toolset_20260401",
            "default_config": {"enabled": True, "permission_policy": {"type": "auto"}},
            "configs": [
                {"name": "web_fetch", "enabled": False},
                {"name": "web_search", "enabled": False},
            ],
        },
    ],
)
```

This enables the toolset and turns off both web tools. Under the `auto` permission policy, a call can pause for your approval. Set `enabled` to true on `web_fetch` or `web_search` only when the job needs the web.